Models for lipophilicity (LogD) and acid/base ionization (pKa) are accessible in Claude through an MCP server whose marketplace listing shows a tool count of two. One of them is `predict_properties`, and the other is `list_available_models`. Both tools belong to the Inductive Bio plugin, which is listed at claude.com/marketplace/plugins/inductive-bio.